Halfway through preparing a conference kit in a Cowork project, Amara saw a card from Claude asking whether the handout should be one page or two. She was about to join a meeting and feared that everything would stall until she returned.

Claude can put a choice to the user as a card in the project when the organization deploys Claude Desktop with its own model provider and has turned on the project coordinator. Amara answers by selecting an option on the card or by replying in the chat. The first answer counts, so she should decide before responding in either place.

Work that doesn't depend on her answer, such as the attendee list, goes on meanwhile.